Oluwaseun's web host shows GET requests for his app's JSON description file arriving from unfamiliar servers whenever a user connects his budgeting app to a Model Context Protocol (MCP) server. He wonders whether something is broken.

The requests are part of the Client ID Metadata Documents flow in MCP authorization (version 2026-07-28), where the file's HTTPS URL is the app's identifier. His client sends an authorization request such as:

```
client_id=https://app.example.com/oauth/client-metadata.json
redirect_uri=http://localhost:3000/callback
```

The authorization server authenticates the user, detects the URL-formatted `client_id`, and fetches the document with a GET request. It then validates that the document's `client_id` matches the URL, that the `redirect_uri` is in the allowed list, and that the structure is valid. Optionally, it also checks that the domain is allowed by a trust policy. Oluwaseun keeps the file reachable so these fetches succeed.